The organization's owner and the IT help desk are the two contacts for Claude for Government users who need help, and each covers a different subject. The organization's owner is the person to ask about a user's access or usage allowance. The IT help desk is the one to ask about the app, such as Claude Desktop.